**What is CodeRabbit, and what does it have to do with Claude?**

CodeRabbit is a code review platform that is powered by Claude and listed in the Claude Marketplace. Its listing there calls it "the collaborative AI platform for software engineering teams that need to understand, validate, and trust AI-generated code at scale." The aim stated on the listing is to help engineering teams turn AI-generated code into production-ready software. The intended audience is therefore teams that work with large amounts of code written by AI and need a way to check it and rely on it.